**What is `api_key_not_restricted_to_organization`?**

*An older key of ours gets a 400 `invalid_request_error` from the Claude Compliance API, with that value in `error.details.error_code`. The message:*

```text
The Compliance API is on for this organization and off for its parent organization, and this key is not restricted to this organization. Create a new key restricted to this organization.
```

The cause is timing. Your key was created in a linked Claude Console organization with Enterprise Frontier Safeguards before the Compliance API turned on for that organization alone, and a key of that kind can cover every organization under the parent. Create a new Console Admin API key in the same organization, then resend with it. The new key is restricted to that one organization.